**Q: Events in my Zoom Meeting SDK iOS app behave unpredictably and I can't see a pattern. Where do I look first?**

Look at how your event listeners are attached and removed. The fast decision tree in the Meeting SDK iOS 5-Minute Preflight Runbook, a file in the partner-built Zoom plugin for Claude, traces random event behavior to listeners that were attached multiple times or detached too early. Elsewhere, the runbook places handler registration in the SDK initialization step and listener removal in component or app teardown, and it says to keep handlers idempotent to avoid duplicate actions.